Something looks off to a developer at a furniture-rental company: she signed in through the terminal this morning, yet her inventory agent seems to ignore that sign-in. Her shell profile still exports a key from an older project.

With Claude Managed Agents (beta) on the Claude API, sign-in through Anthropic's `ant` CLI works like this:

```bash
ant auth login
```

The command opens a browser. On the first sign-in, she selects an organization, if she belongs to more than one, and then a workspace. From then on the Claude SDK and the `ant` CLI use those credentials automatically, with one exception: this does not hold when `ANTHROPIC_API_KEY` is set.

That exception fits her symptom. Once she removes the leftover `ANTHROPIC_API_KEY` from her environment, the SDK and the CLI use the credentials from her sign-in.